**Q: How usable are executive decks from Claude Cowork, and what still needs a human? Asking as a program manager.**

Maggie Flinn, Lead Program Manager at HubSpot, uploads raw analysis with a clear ask, for example "8 slides, cut the granular data, spotlight adoption momentum, end with three asks." She gets back a narrative arc with speaker notes, and said the structure and framing are usually 80 to 90% usable. Her rework goes to parts that need her own context, such as pressure-testing whether the asks are realistic given actual resourcing constraints. She doesn't take Claude Cowork's first output and run. She iterates with follow-ups like "flag where I'm under-resourced" or "reframe this as an ask instead of a status update," and said each round sharpens the draft.